**How do I see all the threads in one Managed Agents session?**

*I have a session ID from Claude Managed Agents and want to know which threads are in it. What do I call?*

Use the List Session Threads endpoint of the Claude API, which is part of the Managed Agents beta: `GET /v1/sessions/{session_id}/threads`. Its only path parameter is `session_id`, a string, and the response contains the threads that belong to that one session.

```bash
curl https://api.anthropic.com/v1/sessions/$SESSION_ID/threads \
    -H 'anthropic-version: 2026-10-21' \
    -H 'anthropic-beta: managed-agents-2026-04-01' \
    -H "Authorization: Bearer $ANTHROPIC_API_KEY"
```

Set `$SESSION_ID` to your session's ID. The query parameters `limit`, `page` and `statuses[]` are all optional, so the plain request above is enough to get a first page of threads.